**How to locate and inspect a plugin with cowork-plugin-customizer**

These are the opening steps that the cowork-plugin-customizer skill, from Anthropic's knowledge-work-plugins repository, gives Claude before any edit is made.

1. Work in the right environment. The skill needs the Cowork desktop app, where the plugin directories `mnt/.local-plugins` and `mnt/.plugins` are mounted.

2. Search both directories for the plugin by name:

```
find mnt/.local-plugins mnt/.plugins -type d -name "*<plugin-name>*"
```

3. Stop if nothing turns up. A missing directory likely means that the user is running the conversation in a remote container. Claude is told to abort and say: "Customizing plugins is currently only available in the desktop app's Cowork mode."

4. Read the plugin's files to understand its structure before changing anything. Some plugins include a legacy `commands/` directory. According to the skill, the Cowork UI now shows commands and skills together as a single "Skills" concept, so `commands/*.md` files are handled the same way as `skills/*/SKILL.md` files.

5. Check whether the plugin is still a template. Placeholders prefixed with `~~` are customization points waiting for real values, and this command lists them:

```
grep -rn '~~\w' /path/to/plugin --include='*.md' --include='*.json'
```

A match such as `~~Jira` would later be replaced with the organization's tool, `Asana` in the skill's example, and `~~your-team-channel` with a real channel such as `#engineering`.

6. Leave every name as it is. The skill says never to change the name of the plugin or skill being customized, and that rule covers directories, files, and the plugin and skill name fields.